**Two layouts for running user-submitted code, compared**

A data-analysis product uses Claude Managed Agents with self-hosted sandboxes (beta) on the Claude API. Users upload scripts that the agent executes, so the code is untrusted. The team sketches two layouts.

**Layout A: everything shared.** One environment serves all users, sessions share a filesystem, and outbound traffic is open.

- The environment service key (`ANTHROPIC_ENVIRONMENT_KEY`) is scoped to one environment's work queue. Here that queue holds everyone's sessions, so the key reaches all of them.
- Memory stores live with Anthropic, but the worker (the process serving a session) holds a working copy under `/mnt/memory/` and syncs changes back. Keeping one session away from another's copy on a common filesystem falls to the team, as do the permissions on that path.
- A compromised tool execution can contact arbitrary external hosts.

**Layout B: split by user.** Each user gets a separate workspace and environment.

- Each key now extends to one user's sessions only.
- VPC and firewall rules permit outbound calls just to the endpoints that the tools require.
- Each sandbox mounts only the directories its tools need.

Layout B fits untrusted code better, but one chore remains in both. The worker deletes its working copy when it is done with a session, and a worker that exits before teardown leaves the copy on disk for the team to clear.

The split looks different on Claude Models on Google Cloud (Anthropic managed). There the worker uses platform credentials, and its IAM role applies to every workspace in the Google Cloud project. Separate workspaces do not narrow its reach, so each untrusted workload needs its own project.